Freelancer Owen has been typing out his client's column names by hand whenever he asks Claude for a query. He would rather have the database describe itself.

The Claude Cookbook notebook "How to make SQL queries with Claude" reads the schema, the table's column names and types, directly from SQLite in Python. `PRAGMA table_info(employees)` returns one row per column, where `col[1]` is the name and `col[2]` is the type. The notebook places each pair on its own line inside a `CREATE TABLE EMPLOYEES (...)` string, using `cursor`, a `sqlite3` cursor:

```python
schema = cursor.execute("PRAGMA table_info(employees)").fetchall()
schema_str = (
    "CREATE TABLE EMPLOYEES (\n" + "\n".join([f"{col[1]} {col[2]}" for col in schema]) + "\n)"
)
```

Printing `schema_str` shows:

```
CREATE TABLE EMPLOYEES (
id INTEGER
name TEXT
department TEXT
salary INTEGER
)
```

Owen inserts that string into the prompt sent to Claude, ahead of the question.